A front-end developer for a public library's website notices odd visitor behavior around a catalog search form and wonders whether some people cannot use it properly. He has behavior data from Microsoft Clarity but has run no hands-on checks. The clarity-accessibility skill, included in Automations.app's Microsoft Clarity Skills plugin in the Claude marketplace, addresses this gap.

According to the listing, the skill turns behavior signals into accessibility review hypotheses, meaning ideas about possible problems that a review should examine. It does so while distinguishing analytics clues from direct accessibility testing. For the developer, the difference is practical: a pattern in the Clarity data is a clue about the search form, while a direct test of the form is a separate kind of evidence. The skill's output is the set of hypotheses, which he can take into an accessibility review.